Two engineers on a chess-coaching app disagree. One wants to condense everything before the twentieth-from-last message, wherever that lands. The other worries about the reasoning blocks that the app stores and resends with each move review.

Which of them is right depends on what the app sends. Keep-tail compaction, a beta feature enabled with `compact-2026-09-04`, has no parameter for choosing kept turns: the developer picks a cut, summarizes what precedes it, and resends the rest word for word. If the app returns thinking blocks on a model with preserved thinking, that thinking stays valid only while the conditions for kept thinking hold, and one of them limits where the cut can fall. An arbitrary index is then not a free choice. Cutting between a reply and the next `user` message meets that condition, as does cutting at the end of a request already made.